A first-year teacher uploads a fractions lesson she wrote herself. It lists no standard, and she isn't sure which one it teaches.

For this case, the `k12-lesson-differentiation` skill in Anthropic's anthropics/k12-teacher-skills repository begins with a keyword search in the Learning Commons Knowledge Graph, when that connector is available:

```
find_standard_statement(keywords=["<word or phrase>", "<word or phrase>", …], academicSubject="<subject>")
```

The `keywords` parameter is a list of topic words or phrases, not a single string. A standard matches if ANY of them appears in its description. Claude is told to pick the best-matching entry from the returned `standards` array. That entry's `code` can seed a follow-up code search for related standards. Searching its parent prefix, for example, pulls the whole family, because code search returns a code and everything beneath it.